Finance has just changed the sponsorship cap, and Colette, the marketing director, remembers that the old figure was saved for Claude months ago in the requests channel. She doesn't want the next colleague who asks to be given an outdated number.

The figure sits in Claude Tag's channel memory, which holds entries saved with `@Claude remember for this channel:` and applies them to everyone's threads in that Slack channel. To correct it, Colette first asks what is stored, posting in the same channel:

```text
@Claude what do you remember about this channel?
```

She finds the sponsorship entry, which still says conferences are capped at $5,000, and tells Claude to update that entry with the new limit. Since people who ask about sponsorships get their answer from channel memory, those two steps are the ones to take whenever a saved policy changes.